**Q: Fresh MCP tunnel provisioned, OAuth tokens rotated, Anthropic support notified. Can I flip the replacement on now and read the logs tomorrow?**

Hold off: the log review comes before the new tunnel goes online, not afterward. It is the final step in responding to a suspected compromise of an MCP tunnel on Claude Platform (research preview).

Three sets of logs need inspection: those from the proxy, those from cloudflared, and those from the MCP servers. Focus on the window of time in which you suspect the compromise happened. Checking only one of them leaves the review incomplete. Once you have gone through all three for that period, bring the re-provisioned tunnel online and restore service.